**Q: I found our requests-per-minute cap in the Claude Console, but the monthly cost cap is what I'm after. Am I in the wrong place?**

Yes, you want the other page. The Claude Console splits Claude API limits across two pages:

- Rate limits: `https://platform.claude.com/spending/rate-limits`
- Spend limits: `https://platform.claude.com/spending/spend-limits`

You were looking at rate limits, which are the maximum requests per minute (RPM) and tokens per minute (TPM). The monthly cap is called a spend limit, meaning the maximum monthly cost for API usage, and it is shown at the second address. Both URLs share the `/spending/` path, so only the last segment differs. Both kinds of limit belong to your organization's usage tier.